**How do I get Claude to work with the tools my team already has?**

*Question:* My team keeps its work in a handful of tools that we've used for years, and nobody wants to switch. I'm new to Claude and don't know the terminology. Is there a feature that links Claude to what we already use?

*Answer:* Yes, and the word to look for is connectors. Connectors are the Claude feature that links Claude to the tools and data sources a team is already working with. To read about the feature, open the Connectors collection in the Claude Help Center, at https://support.claude.com/en/collections/15399129-connectors, which gathers Anthropic's help articles on the subject.